**Do eval audit findings always mean a rebuild? Ours (for a Claude API prompt comparison) has me dreading a rewrite.**

Not always, because some findings are fixed by a small change. Typical examples are:

- adding a `status` field
- pinning a seed
- normalising values before comparing them
- randomising A/B
- re-drawing the train/test split

Check your list for items of this size before planning a rewrite. A split that was selected by baseline score, for instance, is one of the most severe defects, and its remedy is to draw the split again at random, stratified by `tags[0]`. When a finding is this small, the auditor should offer the fix and make it, instead of only flagging the problem.